To take repetitive work out of a sales rep's day, Claude can analyze a call transcript, fill in CRM fields in Salesforce or HubSpot, and draft a follow-up email citing the specific pain points from that call. Sales leaders on the same platform set up automated triggers for churn risk and make requests like "Generate a report on why we lost deals to Competitor X last quarter." Both sets of uses are features of Attention, as described in Anthropic's case study.